**The browser profile in a Claude browser toolset session**

The browser profile for a session of the beta browser toolset (Claude Python and TypeScript SDKs) should be fresh at the start, and the browser's environment should contain no credentials. A signed-in account is acceptable only if you would hand Claude both its data and its actions. The concern is `javascript_exec`, the member that runs script in the page. It executes with that page's authority, which covers cookies, storage, and signed-in sessions.